A refused turn is treated differently depending on which Claude Platform product produced it. With Managed Agents, you deal with the turn as Anthropic's "Refusals and fallback" guidance describes. With the Messages API, you have the additional option of sending the refusal's token on a retry to another model to lower that retry's cost. This option is exclusive to the Messages API and is the beta feature named fallback credit (`fallback-credit-2026-07-01`).